**Our build box can't install an SDK. How do I create a memory store and inspect it from there?**

Call the HTTP API directly. Claude Managed Agents memory stores (public beta) live under `/v1/memory_stores`:

```
POST /v1/memory_stores
GET  /v1/memory_stores/{memory_store_id}/memories
POST /v1/memory_stores/{memory_store_id}/memories/{memory_id}
GET  /v1/memory_stores/{memory_store_id}/memory_versions
```

The first route creates a store, the two `GET` routes list its memories and its versions (the snapshots recorded for each change), and the remaining `POST` targets one memory. These requests need the `agent-memory-2026-07-22` beta header, and sending `managed-agents-2026-04-01` alongside it returns a 400. The command-line equivalent is `ant beta:memory-stores ...`.